**GetAudioRawdataHelper and createRenderer in a Zoom meeting bot**

`GetAudioRawdataHelper()` and `createRenderer` are the Zoom Meeting SDK calls that the Zoom plugin's meeting-bots guide uses to subscribe to media after `StartRawRecording()` has succeeded. The audio helper is subscribed with an `AudioRawDataDelegate`, the object that receives raw audio. For video, an `IZoomSDKRenderer` is created, set to 720P and subscribed to the user ID held in `activeSpeakerUserId`.

```cpp
GetAudioRawdataHelper()->subscribe(new AudioRawDataDelegate(), true);

IZoomSDKRenderer* renderer = nullptr;
createRenderer(&renderer, new VideoRawDataDelegate());
renderer->setRawDataResolution(ZoomSDKResolution_720P);
renderer->subscribe(activeSpeakerUserId, RAW_DATA_TYPE_VIDEO);
```